While testing a help-desk agent, a support engineer called Aiko keeps a handwritten list of the tools her agent has, and she wants to record each one under its complete name. She is building in a Python breakout of the Agent SDK workshop (anthropics/agent-sdk-workshop), where tools come in categories, named groups such as `support` or `ops` that `config.py` enables.

She does not need to look each name up, because one pattern covers them all: `mcp__<category>__<tool>`. The prefix `mcp`, the category and the short tool name are joined by double underscores. The `lookup_customer` tool belongs to the `support` category, so its full name is:

```text
mcp__support__lookup_customer
```

Applying the same rule, Aiko writes `get_ticket`, also in `support`, as `mcp__support__get_ticket`, and `query_metrics` from `ops` as `mcp__ops__query_metrics`.